While reviewing the anthropics/financial-services repository, a quant developer named Tomás finds the same valuation method written up in two folders. He wants to know which copy is the original before he edits anything.

These files are skills: domain expertise, conventions and step-by-step methods that Claude draws on automatically when they are relevant. Claude for Financial Services keeps them in two places:

```
plugins/vertical-plugins/<vertical>/skills/   # authored here, once
plugins/agent-plugins/<slug>/skills/          # bundled, synced copy
```

A vertical plugin is a bundle for one area of financial services, such as equity research, and skills are authored once inside these verticals. Each named agent then bundles a synced copy of the skills it needs, which keeps the agent plugin self-contained. For Tomás, the version under `vertical-plugins` is the original, and the one under `agent-plugins` is the copy that ships with an agent.